A person with an actual legal problem should look for a lawyer before turning to a study plugin, and the quickest way in is the local lawyer referral service. In England & Wales that means the SRA or Bar Standards Board, in the US the state bar, and in Canada, Australia, Ireland, Northern Ireland or Scotland the Law Society, with an equivalent body elsewhere. Legal aid organizations and nearby law school clinics are further options. This is the guidance Claude is told to give by the cold-start-interview skill of the law-student plugin in Anthropic's claude-for-legal repository.